**Microsoft Foundry and the API for adaptive thinking**

Microsoft Foundry lists adaptive thinking under one API whichever hosting option is chosen: the Messages API. This is true of Microsoft Foundry (hosted on Anthropic) and of Microsoft Foundry (hosted on Azure), and neither has a Managed Agents entry for the feature. Adaptive thinking has Claude decide per request whether to reason. Where it is off by default, a Messages API request turns it on with:

```json
{"thinking": {"type": "adaptive"}}
```